`aud` and `iss` tie an agent token from self-hosted Claude Managed Agents to its two ends, while `exp` and `iat` tie it to a span of time. The token is a short-lived JWT that the server signs and sends with an agent's MCP calls. The MCP server or gateway that receives it requires `iss` to equal your issuer URL and `aud` to equal that receiver's audience. For timing, `exp` has to be in the future, and `iat` must not be. These four tests are part of a longer list that also covers the signature, `typ`, `token_use` and `agent_id`.